# Annotated JSON: one message that redefines a tool

A recipe assistant on the Claude API began its conversation with `convert_units` in the `tools` array. Ten turns in, the tool needs an extra `ingredient` input. With the beta header `inline-tools-2026-09-15`, the application leaves `tools` untouched and appends this message:

```json
{
  "role": "system",
  "content": [
    {
      "type": "tool_addition",
      "tool": {
        "type": "tool_definition",
        "definition": {
          "name": "convert_units",
          "description": "Convert a kitchen measure for a given ingredient.",
          "input_schema": {
            "type": "object",
            "properties": {
              "amount": {"type": "string"},
              "ingredient": {"type": "string"}
            }
          }
        }
      }
    }
  ]
}
```

**`role`.** Every change after the first request arrives as one appended system message. Since earlier content keeps its position and wording, `thinking` blocks on a model with preserved thinking, which are checked against the conversation that came before them, continue to verify.

**`tool_addition`.** This block serves for new tools and for revised ones. Its counterpart, `tool_removal`, withdraws a tool by reference.

**`definition`.** The whole `tools` entry goes here, with name, description and `input_schema`, and not only the fields that changed.

**`name`.** Because `convert_units` already exists and this definition differs, the new version takes over from this message on. The name has to stay with the same type of tool; giving it to a different type produces a 400.

**Two optional settings, absent above.** `defer_loading: true` may be written inside `definition` to defer the tool. `cache_control` may be set on the block or inside the definition, but only in one of the two. The settings don't combine: a deferred definition must never carry `cache_control`.